`claude_artifact_invite_role_updated` appears in the Compliance API activity feed (`GET /v1/compliance/activities`) when a member changes the access level of an email invitation to a Claude artifact for a person outside the organization. It covers both states of an invitation: one that is still pending and one that has already been accepted. The activity is recorded in the artifact owner's organization, and the member who made the change is the `actor`.